A screening scientist has one known binder in her control set, the target's natural receptor. She would like a second one that grips the same surface more tightly, so that her positive controls do not rest on a single molecule.

The Binder Gauntlet sample in Anthropic's life-sciences repository supplies one for its target, the IgV domain of human PD-L1. PDB entry 5IUS is an X-ray structure at 2.9 Å of human PD-L1 in complex with an engineered high-affinity PD-1 variant. PD-1 is PD-L1's natural receptor, and its chain from entry 4ZQK is the first positive control. The variant chain from 5IUS is the second, and the entry shows the same PD-L1 face bound more tightly. The script `fetch-sample.sh` downloads it as `target/5IUS.cif`.